**Troubleshooting: an MCP App does not display or behave in the MCP Inspector's Apps tab**

MCP Apps are tools that carry UI, and the MCP Inspector web client draws them in a sandboxed iframe. Four causes are worth checking when the frame is blocked, disappears, or cannot call a tool.

**The address bar shows `http://[::1]:...`.** A `frame-ancestors` Content Security Policy (CSP) gates the sandbox, and a bracketed IPv6 literal is not valid as a CSP host-source. Reopen the Inspector at `localhost`, `127.0.0.1`, a hostname, or a LAN IPv4 address.

**The Inspector page is `https://`.** By default the sandbox URL is plain `http` on the bind address, so the page blocks the frame as mixed content. How the page became `https` makes no difference: a proxy triggers the block, and so do `INSPECTOR_TLS_KEY_PATH` and `INSPECTOR_TLS_CERT_PATH`, which secure the UI listener only. Behind a TLS reverse proxy, set `MCP_SANDBOX_FULL_ADDRESS`, and `MCP_APP_ORIGIN_FULL_ADDRESS` too, to the public `https://` address where the browser reaches each listener. If the variables appear to have no effect, look for a warning, because a value that shares an origin with the Inspector UI is ignored.

**The view's tool call fails with `-32602`.** The Inspector, acting as host, enforces the app's grants. It refuses a `tools/call` from the view when the target tool's `_meta.ui.visibility` excludes `"app"`, or when the server does not list that tool. The refusal happens before the request reaches the server, so check the tool's visibility and the server's tool list.

**The frame vanishes.** The host removes any frame that attempts to navigate away from the document it loaded, and it displays the reason. Read that message and remove the navigation from the app.